File resources (`type: "file"`) in Claude Managed Agents (beta) are uploaded files attached to a session, and one session holds a maximum of 999 of them. GitHub repository resources (`github_repository`) are not restricted to one: a single session can have multiple repositories attached.